Claude Models on Google Cloud (Anthropic managed) is billed through Google Cloud Marketplace. Claude Models on Google Cloud (Google managed) is billed by Google Cloud, which counts it as Agent Platform usage. The billing channel differs between the two offerings, but the charges from either one end up in the same place: your Google Cloud bill.